In Anthropic's Small Business plugin, the job-post-builder skill sets one hard rule for sending offer letters through DocuSign: the envelope, DocuSign's container for a document and its signers, is saved as a draft and never sent. Phase 6 does not advance past "Save as draft" until the user explicitly confirms that they have reviewed the envelope and want it sent. The skill gives its reason in one sentence: "An offer letter reaching a candidate before the owner has read it is not recoverable."